A nonprofit's data volunteer asks a Claude-based assistant for last year's donation total. The donations tool serves results one page at a time, there are 20 pages, and the answer takes far longer than a simple sum should.

The cause is the normal tool loop on the Claude API. The model asks for a call, the developer's code runs it, and the result goes back into the conversation before the model can ask for the next one. The model is sampled again after every round, so 20 sequential pages cost 20 round trips, each with its own time to first token (TTFT), the wait before any response appears. The model also reads every page in full, though only the total matters.

Programmatic tool calling fits such jobs: the model writes one script that makes all the calls and reads only what it prints.